**Q: Does anything from the MCP Events extension arrive on `subscriptions/listen`, or is it all on `events/stream`?**

Exactly one notification does: `notifications/events/list_changed`. In SEP-3415, the Model Context Protocol (MCP) Events extension proposal created 2026-10-05, it is the only Events notification that rides on `subscriptions/listen`, and the reason is that it has no per-subscription state. Pushed event occurrences are different, since each push subscription has its own arguments, cursor and termination error, and so they travel on a dedicated `events/stream` request. A client that uses push delivery and also wants list-change notices therefore handles two channels: `events/stream` for the events themselves and `subscriptions/listen` for `notifications/events/list_changed`.